A new version of a Plugin cannot declare a different name from the Plugin it is added to, and it cannot arrive without its manifest. When a Claude Enterprise organization calls Create Plugin Version in the Claude Plugins API (`POST /v1/organizations/plugins/{plugin_id}/versions`), the uploaded files have to contain a manifest whose `name` matches the Plugin's `name`. That manifest is the file at `.claude-plugin/plugin.json`. Claude Platform (Claude Console) organizations and HIPAA-readiness organizations are outside this API's availability.